Two people at the same church want to talk to Claude about ministry data: the executive pastor and a volunteer coordinator whose access in Planning Center is narrower. The coordinator asks whether his conversations will show the same records as the pastor's. The Planning Center listing in the Claude marketplace answers this by describing how the connection works. Each user connects with their own Planning Center account, so Claude only sees what that user's Planning Center permissions allow. The pastor connects with her account and the coordinator connects with his. In the pastor's conversations, Claude's view is bounded by her permissions, and in the coordinator's conversations it is bounded by his. The account used to connect determines what is visible to Claude.